A construction company has several hundred job numbers in a spreadsheet and wants all of them available as approved labels for claude.ai projects. The developer looks for a way to send the whole array in one call.

Claude Enterprise project tags cover this: a tag key is the category to report on, and it can keep a list of allowed values. The Admin API, in beta for eligible Claude Enterprise organizations, adds just one value per request. In the Python SDK, `client.beta.organization.apps.project_tag_keys.values.create` takes a tag key ID and a single `value`.

For a bulk load, an organization owner can import a CSV file from the tags page in claude.ai, at claude.ai/admin-settings/tags. The company can have an owner import the initial spreadsheet there, then let the script add each new job number with its own request.